Nine Claude models support `output-300k-2026-03-24`, a beta header that lifts the output limit to 300k tokens on the Message Batches API:

- Opus: Claude Opus 5.5, Claude Opus 5, Claude Opus 4.8, Claude Opus 4.7, Claude Opus 4.6
- Sonnet: Claude Sonnet 5.5, Claude Sonnet 5, Claude Sonnet 4.6
- Haiku: Claude Haiku 5.5

The raised limit is a beta and is tied to batch requests.